At a veterinary clinic, the C# program that drafts pet care handouts with Claude should enable its Print button only when the streamed text is over. The developer guesses at a method called `TryPickMessageStop` on the stream event, and the project no longer builds.

That method does not exist in the Claude API C# SDK. Events from `client.Messages.CreateStreaming(parameters)` arrive as `RawMessageStreamEvent` objects, and each TryPick method checks whether an event is of one particular kind. The method names drop the `Message`/`Raw` prefix, so the check for the stop event is called `TryPickStop`. Renaming the call from `TryPickMessageStop` to `TryPickStop` is the fix. The similarly named `TryPickContentBlockStop` is a separate method for content block events and is not the replacement.